**Python example for passing retrieved passages with a question?**

*Anthropic Python SDK, Messages API, no tools. What does the request look like if I want citations?*

Import `SearchResultBlockParam` and `TextBlockParam` from `anthropic.types`. The search result (your text with a source and title) and the question share one user message's `content` list, and you define no tool:

```python
from anthropic import Anthropic
from anthropic.types import TextBlockParam, SearchResultBlockParam

client = Anthropic()

response = client.messages.create(
    model="claude-opus-5-6",
    max_tokens=1024,
    messages=[
        {
            "role": "user",
            "content": [
                SearchResultBlockParam(
                    type="search_result",
                    source="https://docs.company.com/api-reference",
                    title="API Reference - Authentication",
                    content=[
                        TextBlockParam(
                            type="text",
                            text="Keys can be generated from the dashboard.",
                        )
                    ],
                    citations={"enabled": True},
                ),
                TextBlockParam(type="text", text="Where do I generate keys?"),
            ],
        }
    ],
)

print(response)
```

Add more `SearchResultBlockParam` entries to the same list for more passages. All of them must use the same citation setting.